To have a linked cloud account verified again, with its new Claude Platform organization linked to yours, go to the **Linked accounts** page of Anthropic's Verification Portal and open the account. The option depends on what was linked and how: it must be a Google Cloud project or AWS account, linked through the Link a cloud account setup steps. Accounts that meet both conditions have a button labeled **Refresh**.